**When a RAG system answers from irrelevant context**

Completely wrong answers from a Retrieval Augmented Generation (RAG) system can trace back to irrelevant text that was inserted into the prompt. One cause of that irrelevant text is a poor way of splitting the documents into pieces. The splitting step is called text chunking, and developers building RAG with Claude on Google Cloud's Vertex AI should treat it as one of the most critical parts of the pipeline, because its quality carries through to the whole system.